**Q: I'd rather not squash every screenshot to 720p. How do I calculate the biggest image Claude's computer use API will take without distorting it?**

Use `compute_max_api_fit(native_w, native_h)` from Anthropic's May 13, 2026 article "Best practices for computer and browser use with Claude." It returns the largest resolution that fits the API limits while preserving aspect ratio.

```python
import math

# 1568 for 4.6 family, 2576 for Opus 4.7
MAX_LONG_EDGE = 1568

# 1.15MP for 4.6 family, 3.75MP for Opus 4.7
MAX_PIXELS = 1_150_000

def compute_max_api_fit(native_w: int, native_h: int) -> tuple[int, int]:
    aspect = native_w / native_h
    h_from_pixels = math.sqrt(MAX_PIXELS / aspect)
    w_from_pixels = h_from_pixels * aspect

    if native_w >= native_h:
        w = min(w_from_pixels, MAX_LONG_EDGE)
        h = w / aspect
    else:
        h = min(h_from_pixels, MAX_LONG_EDGE)
        w = h * aspect

    w = min(w, native_w)
    h = min(h, native_h)
    return int(w), int(h)
```

The function first derives a height from the pixel budget as the square root of `MAX_PIXELS / aspect`. It then caps whichever edge is longer at `MAX_LONG_EDGE` and computes the other edge from the aspect ratio. The last two `min` calls keep the result from exceeding the native width or height.